**Tool reference for the Windmill HR connector**

Windmill HR is a Claude marketplace connector for Windmill, a performance review platform. Its listing names the tools that the connector provides, and they are sorted here by subject, with the identifiers exactly as published.

Employee and member tools include:

```
employees_count
employees_groups_load
employees_query
employees_update
members_count
members_invite
members_query
```

Feedback forms the largest of these groups, with nine names. Three of them carry the `feedback_requests_` prefix and one refers to shoutouts:

```
feedback_create
feedback_delete
feedback_edit
feedback_load_visibility_setting
feedback_query
feedback_requests_cancel
feedback_requests_create
feedback_requests_query
feedback_shoutouts_load_config
```

For 1:1s (one-on-one meetings), the names mix hyphens and underscores and use two different prefixes, `one-on-one-events_` and `one-on-ones_`:

```
one-on-one-events_next
one-on-one-events_query
one-on-ones_calendar_query
one-on-ones_create
```

Three further tools stand outside those groups. Two are named for the help center, and the third is `load_resources`:

```
help_center_page_load
help_center_search
load_resources
```

A single listed tool begins with `ona`:

```
ona_collaborators_top_query
```

It sits alongside the feature that the listing calls workforce insights. Under that heading, the connector can query aggregated stats and surface each person's top collaborators through organizational network analysis.

The underscore-only style of the employee, member, feedback and help center tools differs from the hyphenated style of the 1:1 tools, so the 1:1 identifiers are the ones to copy with the most care.